Checkpoint 1 of the canva-creator skill, in Anthropic's small-business plugin, closes the posting calendar stage. The skill has Claude present the calendar and ask: "Does this match the plan? Any dates to shift, channels to add, or themes to swap?" Claude iterates until the owner approves, then restates the split before moving on: "N rows go through Canva, M rows go through text-only drafting". The skill's reasoning is that catching a miscategorization at this point is free, while catching it after generating designs is not.